**Adding the Slack MCP server in Cursor**

The Slack MCP server can be added to Cursor with the Add to Cursor button or by hand. The manual route in the Slack plugin's instructions goes as follows:

1. Open **Cursor → Settings → Cursor Settings**, or press `Cmd+,` on macOS or `Ctrl+,` on Windows/Linux.
2. Click the **MCP** tab.
3. Add the Slack configuration and save it.
4. Click the connect button that appears to authenticate into the Slack workspace.